**Raw request body in Zoom webhook verification**

The raw request body is the exact sequence of bytes that arrives with a Zoom webhook request, before any JSON parsing. According to the webhooks troubleshooting guide in the Zoom plugin for Claude (anthropics/knowledge-work-plugins), signatures should be verified against those bytes, so the handler has to capture them before it parses the JSON. A body that is parsed and then serialized again can differ in whitespace or key order, and an HMAC (keyed hash) computed over that version fails the check.